When segment data exists for an acquisition target, its revenue is laid out in a table giving each segment's revenue in millions of dollars, its share of the total and its year-over-year growth, with a short customer analysis underneath. Without segment data, the 2-3 sentence qualitative analysis takes the table's place. Together these form Revenue Mix & Customer Profile, one part of the Corp Dev tear sheet defined by the tear-sheet skill in the S&P Global plugin.